The incumbent, in an eval-driven cost walk over Claude model tiers and effort levels, is the cell currently recorded as having passed the quality floor, and its cost is written c*. When the cell at tier k and effort e passes, three things follow. That cell is recorded as the incumbent, the remaining cells of row k are dropped, and the walk steps down a tier. From that point it enters only cells projected to cost less than c*.